A logistics analyst named Tomás wrote a Python script that feeds shipment questions to an agent one after another, using the Claude Agent SDK. Some nights his `query()` loop simply ends with several questions unanswered, and no exception is raised. He had been checking his API key, which was the wrong place to look.

A Python `query()` loop that stops silently before all messages are answered is a streaming input problem in the Agent SDK. Three messages point to the same area: `Operation aborted`, `Claude Code process aborted by user` and `Prompt stream failed; closing stdin`. Tomás should turn to the streaming input entries of the Agent SDK troubleshooting guide. Authentication symptoms such as `Invalid API key` or `Not logged in` are different and are covered by the error reference.